**Choosing the organization from the account menu**

The account menu at the bottom of the sidebar in Claude Desktop on third-party (3P) lets a user choose their organization. With the Enterprise Admin Console, this is the fix when the menu shows another organization name after a data copy to a new device and the administrator has found no managed profile that keeps the device off the admin console. The user picks the correct organization from the menu and signs in if the app asks.